**Choosing how to create the IAM roles for EFS storage on Amazon S3**

Enterprise Frontier Safeguards (EFS, in beta) can keep a workspace's Sealed Safety Data in an S3 bucket that you own. Anthropic needs IAM roles in your AWS account to use the bucket. The **Create in AWS** step of the Claude Console's **Connect storage** dialog offers three routes, and they differ in how much role work falls to you.

**CloudFormation or Terraform.** Either one suits a team that can run the dialog's setup file. The stack deploy, or the Terraform apply, that produces the bucket and its KMS key produces every role in the same run. No separate role command follows.

**Your own tooling.** With this route you build the roles from the CloudFormation template. The option lists role ARNs, and each needs a matching role with precisely the name inside that ARN. Full trust policies and permissions come from the template, with `TranscriptsRolePolicy` and `ReviewRolePolicy` holding the permissions for the `transcripts` and `review` roles. You also take on the verification, since **Test setup** never inspects role permissions or trust policies.

**Connecting, on any route.** Sign in to the Anthropic organization whose workspaces will use the bucket, as the roles accept no other organization's ID. Open the Data retention page and pick **Organization** at the top. In **Storage destinations**, which are the Claude Console's records of customer buckets, click **Connect storage** for a fresh start or **Finish setup** to resume a dialog begun earlier. If the setup file has already run, continue to **Test setup**.